**How to Count Tokens, Embed and Compare Texts with the `voyageai` Package**

These steps follow the Voyage AI embeddings guide in the Claude Cookbooks. An embedding is a vector of floating point numbers that represents a text string, and Voyage AI is Anthropic's preferred provider of them.

**1. Set up.** Install the package with `pip install -U voyageai` and store your key in the environment variable `VOYAGE_API_KEY`, which the client reads automatically.

**2. Count tokens first.** The client can report the number of tokens in a string before you embed it. The text goes inside a list:

```python
import voyageai

vo = voyageai.Client()
total_tokens = vo.count_tokens(["Sample text"])
```

**3. Embed the texts.** This call returns two vectors, each holding 1024 floating-point numbers:

```python
texts = ["Sample text 1", "Sample text 2"]

result = vo.embed(texts, model="voyage-2", input_type="document")
```

**4. Score the pair.** Because Voyage normalizes its embeddings to length 1, taking the dot product of two vectors gives essentially the same result as computing their cosine similarity. NumPy's `np.dot` is enough:

```python
import numpy as np

embd1 = result.embeddings[0]
embd2 = result.embeddings[1]
similarity = np.dot(embd1, embd2)
```

**5. Look up the cost.** No prices for Voyage embeddings appear in the cookbook guide. It directs readers to the pricing page on the Voyage website, at docs.voyageai.com/pricing, and says pricing information should be checked there.